`agent.message` text can carry file contents out of a Claude Managed Agents (beta) session when Files API filtering by `scope_id` is unavailable, as with an older SDK or an endpoint error. The developer sends a follow-up `user.message` that asks the agent to `read` each file under `/mnt/session/outputs/` and return the contents, and the agent streams the bodies back in its messages. Only text files can be recovered this way, and the streamed content costs output tokens. It is meant for getting unblocked, not as the primary retrieval path.